**Update RBAC Group Default Claude Code Managed Settings**

Update RBAC Group Default Claude Code Managed Settings is a Claude API endpoint at `POST /v1/organizations/claude_code/managed_settings/rbac_group_default`. It sets the default Claude Code managed settings, replaces them if a document is already stored, or clears them when `null` is sent as the `settings` value. The endpoint is part of the Claude Code Managed Settings API, a beta that only Claude Enterprise organizations can use, and each call needs the header `anthropic-beta: ce-claude-code-managed-settings-2026-10-06`.